**Claude Security plugin: security policy**

The Claude Security plugin for Claude Code, kept at `plugins/claude-security` in the anthropics/claude-plugins-official GitHub repository, uses agents to scan a codebase for vulnerabilities. It ships with a security policy in `SECURITY.md`. The policy opens by stating that the plugin "is a security tool, so it is held to the standard it applies to other people's code." It follows that with a direct request: anyone who finds a vulnerability in the plugin itself should report it.